**Q: We've picked our voice attributes. How does the Marketing plugin's `/brand-review` skill want each one written up?**

Anthropic's brand-review skill gives every chosen attribute a heading with its name and four entries beneath it:

```
**[Attribute name]**
- **We are**: [what this means in practice]
- **We are not**: [common misinterpretation to avoid]
- **This sounds like**: [example sentence demonstrating the attribute]
- **This does NOT sound like**: [example sentence violating the attribute]
```

Two of the entries describe the attribute in words: one gives its practical meaning and the other names a common misreading to avoid. The remaining two are sample sentences, one that shows the attribute working and one that breaks it.